A veteran seller of commercial insurance writes short, dry, slightly wry emails, and his contacts know them on sight. He would like help drafting more of them, but he refuses to send anything that sounds like someone else wrote it.

Apollo's sales engagement platform addresses this with voice and tone matching, one of the components that Claude powers according to Anthropic's customer story about Apollo. Claude analyzes samples of the user's past successful emails to learn that salesperson's writing style. It then adapts all generated content to match the person's authentic voice and preferred tone. For this seller, the samples would be his own earlier emails that worked, and the drafts Apollo produces would be shaped to resemble them.